**Detach Bundle (Claude Tag, beta Organization API)**

Detach Bundle detaches a Claude Tag Bundle from a Slack channel or a Slack workspace. The endpoint is part of Anthropic's beta Organization API and uses `DELETE`. Its path takes `bundle_id` for the Bundle and `target_id` for the Bundle Target, which represents the Bundle's attachment to that channel or workspace. A repeated detach returns 404.

```
DELETE /v1/organizations/claude_tag/bundles/{bundle_id}/targets/{target_id}
```